Vanguard Advisor Tools is a read-only connector for Claude. Under the heading "Data Scope", its Claude marketplace listing states that the connector exposes only publicly available US model data, referring to Vanguard's model portfolios. The listing adds that the connector does not access, return or store any client information, account information or personally identifiable information (PII).